**Claude reads the original answer and plan in Cowork cloud sessions**

In a Cowork cloud session, the answer given to AskUserQuestion and the plan in ExitPlanMode's result reach Claude in their original form. A hook author who tries to swap either one for different content will see no effect there. Claude Code 2.1.321 established this on November 9, 2026, by removing that replacement ability from PostToolUse hooks in those sessions.